Tomasz, who manages a warehouse software team, gave up on Claude in Slack a while ago. It retained nothing about his projects and acted only when asked, so he set a phone alarm to request a status digest each morning.

His experience matches the earlier Claude in Slack (Legacy), which had no memory and did no proactive work. That generation is retired.

Claude Tag, the second generation, differs on both counts. It has per-channel memory, plus workspace notes shared from public channels. It also works proactively through routines and channel watching. A routine is a scheduled or run-once task Claude runs on its own, such as a daily digest, and anyone in a channel can ask Claude to set one up. Tomasz can request the digest as a routine, which runs with the channel's access rather than his own.